# Who Can See a Custom Skill in the Claude API

Agent Skills are folders of instructions, scripts, and resources that extend Claude's capabilities. Anthropic manages the pre-built ones, and developers upload their own, called custom Skills, to a workspace through the Skills API. The workspace is the unit that governs access to them.

A custom Skill is not scoped to an end user, a conversation, or a session. Once uploaded, it is accessible to the entire workspace. Any API key with access to that workspace can do three things with every custom Skill there: read it, use it, and delete it.

The Default Workspace deserves particular attention. Every service account can use it, as can every user whose organization role allows API access, and this is in addition to whatever workspaces they have been added to. Adding a service account to a workspace of its own therefore leaves its access to the Default Workspace in place. Skills that must stay separate belong in their own workspace, and they should be accessed only with API keys scoped to that workspace.

Multitenant platforms apply the same rule at a larger scale. Because the workspace is the isolation boundary for custom Skills, a platform built on the Skills API should create a separate workspace for each tenant. Each tenant's Skills then have hard isolation from every other tenant. By default an organization can have up to 1,000 workspaces, and one that needs more for tenant isolation contacts its account team.

On Claude Platform on AWS and on Claude Models on Google Cloud (Anthropic managed), the cloud provider's IAM controls access to workspaces, so the IAM rules need checking before workspaces are relied on to separate tenants there.